**Q: How do I show a teammate one conversation from my Claude project? If I keep chatting afterward, will they see that too?**

Chats within a Claude project aren't shared by default, so you create a link for the one you want. Click "Share" in the upper right corner of the chat, then click "Share" again in the pop-up to generate a shareable link.

Your teammate won't see what you write later. The link is a snapshot: it holds every message sent before you shared, including any artifacts. Messages sent after that point remain private by default, though you can choose to update the snapshot to include them. This describes classic projects on Team and Enterprise plans.